An organization may have a SCIM or just-in-time provisioning mode stored and still see `login_only` in the Compliance API's effective organization settings. A configured mode shows up only while the mechanism that enforces it is active: `scim_advanced` and `scim_permissive` need directory sync turned on, while `jit_advanced` and `jit_permissive` need single sign-on turned on. The setting that resolves member provisioning in this way has the type `provisioning_mode` and the name `sso_provisioning_mode`.